**A process ended on a server nobody had opened**

Marcus administers a shared research server and noticed that an old Claude Code process had stopped. Its owner said she hadn't opened a session there in months.

Her Claude Desktop on third-party (3P) could still have been connected. At startup, the app reconnects to the SSH hosts that the user used most recently, however long ago that was. With `codeSessionRetentionIncludeSshAndWsl` set to `true` (Claude Desktop 18.19841.0 or later), automatic deletion of idle Code sessions covers SSH and WSL sessions. Before deleting a session on a connected SSH host, the app ends the session's Claude Code process if it knows of no work in that process. Any work there that the app can't see ends along with it.

WSL sessions differ: the app doesn't end the process in WSL.